**Q: My plan: let the Claude Managed Agents agent draft its workflow, read it over coffee, then press go. Is there a gap between drafting and launching where I can do that?**

Not by default. Claude Managed Agents has no approval step before a workflow run (beta) begins. The agent writes the workflow, which is the program that coordinates other agents, and starts the run in the same turn, so nothing pauses for you in between. You can create the gap with an instruction: tell the agent to describe the run it intends and wait for your approval. Should a run start anyway without your go-ahead, the `workflow_run.created` event shows its name, description, and phases, and you can ask the agent to stop it.